`client.beta().environments().create` in the Anthropic Java SDK creates an environment for Claude Managed Agents (beta). It takes an `EnvironmentCreateParams` object holding a name and a config. For a cloud environment, the config is a `BetaCloudConfigParams`, which in turn holds the networking settings. This example names the environment `my-dev-env` and uses limited networking with package managers and MCP servers allowed:

```java
var environment = client.beta().environments().create(EnvironmentCreateParams.builder()
    .name("my-dev-env")
    .config(BetaCloudConfigParams.builder()
        .networking(BetaLimitedNetworkParams.builder()
            .allowPackageManagers(true)
            .allowMcpServers(true)
            .build())
        .build())
    .build());
```